**Unprompted worktree cleanup with Claude Code remote control**

Nobody is asked for confirmation when `claude remote-control` cleans up a worktree belonging to a session it started in `worktree` mode. Cleanup happens at two moments: after the session ends without a crash, or when the `claude remote-control` process shuts down with those sessions still active. Claude Code proceeds only if the worktree has no new commits and no changed or untracked files. For a worktree made by your `WorktreeCreate` hook, the event that runs at these moments is `WorktreeRemove`.